An Enterprise user who opens Claude in the Chrome browser and sees the previous, classic panel should contact their admin. The newer experience, in which the Claude in Chrome side panel runs as a Claude Cowork session, reaches an Enterprise organization only after an owner or admin has enabled Cowork in the cloud as well as Claude in Chrome. Other paid plans differ: Max, Ultra, and Team subscribers have the Cowork side panel, and Pro subscribers receive it when the rollout arrives at their account.